**Q: I'm not a programmer, so I figured making a custom skill for Claude is out of reach. Does it require code?**

A: A simple one doesn't. Skills are reusable workflows that teach Claude to complete specific tasks in a repeatable way, and simple skills are written in Markdown with no code. More advanced skills can include executable scripts. Whichever kind a firm builds, it is uploaded in Claude.ai settings (via the customize tab in both web and desktop), in Claude Code or through the API. Anthropic also offers pre-built skills for PDF, Word, Excel and PowerPoint creation, according to its guide "Claude for the financial industry".